A reply of "Started job 12. The tests are still running." with `status: "running"` and a later reply of "227 passed, 1 failed: test_login" answer the same custom tool call on the Messages API, yet they differ twice over. One is sent immediately after the call and the other afterward, and one keeps the call open while the other ends it. Async tools, a feature of Claude Opus 4.8 and newer models, name the timing difference first result versus late result, and the closing difference running result versus final result.